**Q: What kind of credential does the Claude Tag API expect? Mine is being turned away with a long error code about the organization level.**

The code you're seeing is most likely `organization_level_scoped_api_key_required`. The beta Claude Tag API returns it with HTTP 403 when the credential is not a scoped API key that is bound at the organization level. The credential has to meet both conditions: it must be a scoped API key, and it must be bound at the organization level.

This differs from `api_key_scope_missing`, another 403, which reports that an API key lacks the particular scope a request needs. The details object for your error, `BetaOrganizationLevelScopedAPIKeyRequiredErrorDetails`, contains only the `error_code` field.